`tool_use` is the only stop reason after which a hand-written tool loop in the Claude Go SDK should execute tools. When a Messages API response ends for any other reason, such as `max_tokens`, a tool call inside it may have been cut off. The loop therefore deals with `pause_turn` first (a server-side tool reached its iteration limit) and then leaves before touching any tool unless the reason matches:

```go
if resp.StopReason != anthropic.StopReasonToolUse {
    break
}
```

The code that runs tools sits below this check.